An agent and a session are ready for a mobile-banking prototype's codebase, and the developer's draft request body is a bare string of instructions. The text needs more structure before it is sent.

Claude Managed Agents receives user input as an event of type `user.message`. Its `content` is an array of blocks, each text block having `"type": "text"` and a `text` value. The event is then wrapped in `{"events": [...]}` and POSTed to the session's events path:

```bash
curl -X POST https://api.anthropic.com/v1/sessions/$SESSION_ID/events \
  -H "Content-Type: application/json" \
  -H "x-api-key: $ANTHROPIC_API_KEY" \
  -H "anthropic-version: 2026-10-21" \
  -H "anthropic-beta: managed-agents-2026-04-01" \
  -d '{
    "events": [
      {
        "type": "user.message",
        "content": [{ "type": "text", "text": "Review the auth module for security issues" }]
      }
    ]
  }'
```

Two arrays appear even for one sentence: `events` on the outside and `content` inside the message. The request carries the beta header `managed-agents-2026-04-01`.